A `serverUrl` entry in Claude Code's `deniedMcpServers` list with a fully written hostname and no port covers only the scheme's default port.

```json
{
  "allowedMcpServers": [{ "serverUrl": "https://*.example.com/*" }],
  "deniedMcpServers": [{ "serverUrl": "https://staging.example.com/*" }]
}
```

Under this policy, an MCP server at `https://staging.example.com/api` matches both lists and is blocked, since the denylist takes precedence. A server at `https://staging.example.com:8443/api` is allowed: it fits the allowlist's wildcard pattern, and the denylist entry doesn't match on port 8443.